A plant director skims a defect report that lists bad parts in only two places. She assumes the other places are clear, then starts to wonder whether anyone looked at them.

The `ncr-writeup` skill in Anthropic's Claude for Manufacturing plugin is written to remove that doubt. It requires a nonconformance report (NCR) to address all five containment locations, including those with a zero quantity: `installed_at_customer`, `at_customer`, `in_transit`, `wip_at_machine` and `finished_goods`. Containment here means establishing where the suspect parts physically are. The skill's reason is that an omitted location reads as "none there" rather than "not checked." It also holds that `checked: false` is not `qty: 0`, since one means nobody has looked and the other is a quantity. A report written under this rule shows the director five entries, each indicating whether it was checked.